A design agency's administrator moved page fetching to an in-house MCP server and wonders whether the approval prompts she set up earlier survived. In Claude Desktop on third-party (3P), the move is made with `"replacesBuiltinTools": { "WebFetch": "fetch_page" }` in the server's `managedMcpServers` entry, and the existing controls carry over.

A `WebFetch` entry in `builtinToolPolicy` still applies, as does each user's setting for Web Fetch. Claude Code permission rules and hooks for `WebFetch` keep working too. Claude Code runs no hook under the replacement tool's name, so a hook written for `fetch_page` doesn't fire and should target `WebFetch`. The server entry's `toolPolicy` gives her another control: setting her tool to `"ask"` makes Web Fetch ask, and setting it to `"blocked"` turns Web Fetch off.